**Possible duplicate tag on plugin publish requests in Claude**

**Possible duplicate** is a tag on a pending request to publish a plugin to a Claude Team or Enterprise organization. It appears when the request looks similar to other items in the organization. The review page for a tagged request lists up to three similar items, and each of them has a **Compare** link. Pending requests wait under **Requests** in **Organization settings**.